**Why broad wildcards are risky behind the Agent Proxy**

Private address ranges are reachable from Claude Code's self-hosted Agent Proxy, a public beta, which is the reason to name individual hosts in a Claude Tag bundle and avoid `*` or other broad wildcards. The same narrowing applies whenever you add a credential or rely on an existing bundle. Credentials should have short lifetimes. The bundle's custom connector should carry only the path prefixes and **Allowed websites** entries that it requires, with the Anthropic API's host not among them.